**The 1-hour duration does not convert existing 5-minute entries**

Requesting the 1-hour prompt cache duration on a prompt that adds nothing new leaves existing 5-minute entries with their short lifetime. Anthropic's October 2026 Messages API tests on Claude Fable 5.1, Claude Opus 5.5, Claude Sonnet 5.5 and Claude Haiku 5.5 found that such a request did read the 5-minute entries, in 31 of 31 trials. When the same request was sent again 8 minutes later, it read nothing, in 12 of 12 trials.